**Q: People tell me to "tie the delta to a mechanism" when my Claude app's eval score moves. What would actually count as evidence?**

A: Point to observable behavior that accounts for the movement. One form is a shift in how often the mechanism you are tuning engaged: if you rewrote a tool description, check whether the app now uses that tool at a different rate. Another form is specific flips in the traces, meaning particular cases whose outcome changed between rounds. In eval hill-climbing (edit the app, re-run a fixed eval, repeat), every score delta should have support of this kind. Distrust a delta that has none, since noise or a measurement artifact explains it equally well.